The `/usage` card in Claude Desktop gained three additions in v1.18286.0, released on 2026-07-02: a usage breakdown by model family, source attribution, and usage tips. The release notes listed the change under third-party (3P) deployments, so users of those deployments were the ones who saw the new information on the card.